Lena teaches a coding workshop and normally uses background agents in Claude Code. For one live demo she wants them unavailable, without editing a settings file and then remembering to undo the edit.

The `CLAUDE_CODE_DISABLE_AGENT_VIEW` variable fits, because it turns agent view off for a single session. It is the per-session counterpart of the `disableAgentView` setting, which, when `true`, turns off `claude agents`, `--bg`, `/background`, and the on-demand supervisor.

The two work in one direction only. Once either one has turned agent view off, the other cannot bring it back. With the variable switching it off, a `"disableAgentView": false` in Lena's settings doesn't restore it. Likewise, on a machine where an administrator set `disableAgentView` to `true`, the variable offers no way to re-enable it.